An architect joined a firm whose Claude workspace was set up well before autumn 2026. On his personal account Claude recalls earlier conversations, but at work it seems to start blank, and he wants to know why.

Team and Enterprise plans have their own rules for Claude's memory. In Anthropic's announcement of August 25, 2026, admins controlled the availability of memory for their organization, and memory was off for individual users until they turned it on. A later update changed that default only for members of most organizations created on or after October 31, 2026 (Pacific Time). His firm's organization predates that cutoff, so nothing changed for it. If his admin has made memory available, he turns it on himself in Settings > Memory.